**Where does the beta name go when creating a batch in Go?**

*I have the name of a Claude beta feature as a string and a batch to submit. I'm looking at `anthropic.MessageBatchNewParams` and don't know what to do with the string.*

Switch structs and services. A message batch that uses a beta is created through `client.Beta.Messages.Batches`, and its params type is `anthropic.BetaMessageBatchNewParams`. That struct carries a `Betas` field of type `[]anthropic.AnthropicBeta`, and the beta names are listed there:

```go
batch, err := client.Beta.Messages.Batches.New(ctx, anthropic.BetaMessageBatchNewParams{
    Betas:    []anthropic.AnthropicBeta{"output-300k-2026-03-24"},
    Requests: requests, // []anthropic.BetaMessageBatchNewParamsRequest
})
if err != nil {
    log.Fatal(err)
}
```

The name in this example raises the `max_tokens` cap to 300,000 for batches on supported models, which don't include Claude Opus 5.6 or Claude Sonnet 5.6. Replace it with the beta you need.